**Why isn't `vault_staging.yaml` recognized as a vault?**

*`environment_staging.md` got picked up from its name alone, so I expected the same here. Bug?*

That behavior is deliberate. `ant apply`, the `ant` CLI command that manages Claude API resources as files, can normally work out a file's resource kind from a name that starts with the kind, but vaults are the exception. Other tools call their secrets files `vault.yml`, so a name like `vault_staging.yaml` isn't taken as evidence. You have two fixes: move the file into `vaults/`, or add this top-level field:

```yaml
type: vault
```

Check your CLI version as well, since vault files need 1.34.0 or later.